**`WIN32` as a required definition for the Zoom Windows SDK**

`WIN32` is a preprocessor definition that the Zoom plugin's build-errors guide, in Anthropic's knowledge-work-plugins repository, marks as required in project settings for correct SDK interface behavior. The Zoom Windows SDK wraps platform-specific methods in `#if defined(WIN32)`, so those methods are included only when the symbol is set. If a project omits it, the app will either miss methods that are required or declare methods that don't exist in the interface.